**How long 100 judged RAG questions took**

At roughly 5 seconds a question (the progress bar showed 5.18s/it), 100 questions added up to about 8 minutes 37 seconds. That timing belongs to the full end-to-end evaluation of summary indexing, the Level 2 pipeline in the Claude Cookbook's RAG (Retrieval Augmented Generation) guide of July 2, 2024. It was measured in the recorded run, which paired Claude 3 Haiku as generator with Claude 3.5 Sonnet as judge. Depending on usage tier, a complete run can also meet rate limits.